Client ID Metadata Documents have a known limit in Model Context Protocol (MCP) authorization (specification version 2026-07-28): by themselves, they cannot prevent `localhost` URL impersonation. Authorization servers make up for this with further measures at different requirement levels. They SHOULD display additional warnings when the redirect URIs are `localhost`-only, and they MAY require additional attestation mechanisms for enhanced security. The warnings are recommended, while attestation is optional.